A self-maintained verifier for the Access Transparency transparency log (beta, Compliance API) must be updated before the log begins writing a new leaf version. A leaf version is the fixed set of required and optional fields in a log entry. Your code needs the new version's fields and the rule for which entries to rebuild. That rule is to rebuild an event under each version whose fields include every optional field the served event has as a string, or under every version when it has none, and under no other.